`org_user_invite_rejected` and `org_user_invite_deleted` are two activity types in the Claude Compliance API feed returned by GET `/v1/compliance/activities`. The first, an `OrgUserInviteRejected` object, records that an organization user invite was rejected. The second, an `OrgUserInviteDeleted` object, records that an invite was deleted. Both point to the affected invite through `invite_id`, which holds the invite's tagged ID and is an optional string that may be null.